Two colleagues at an architecture firm disagree about their building-code assistant. One says Claude Fable 5.2 on Microsoft Foundry is covered by the rules for reusing reasoning from earlier turns, and the other can't find it listed. Each is looking at a different hosting.

The feature in question is preserved thinking, which determines which sent-back thinking blocks a model can use. With Microsoft Foundry (hosted on Anthropic), nine models have it in the Messages API: Claude Fable 5.2 and 5.1, Claude Mythos 5.2 and 5.1, Claude Opus 5.6 and 5.5, Claude Sonnet 5.6 and 5.5, and Claude Haiku 5.5.

With Microsoft Foundry (hosted on Azure), the list shrinks to Claude Opus 5.5, Claude Sonnet 5.6, Claude Sonnet 5.5, and Claude Haiku 5.5. It has no Claude Fable model, no Claude Mythos model, and no Claude Opus 5.6. Claude Fable 5.2 therefore points to the Anthropic hosting.